**`403` with no error code in the project tags beta**

A `403` error that has no error code, returned by the Claude Admin API for a project tags request (beta), means that the Admin API key lacks the scope that the request needs. Compare it with a `403` whose `error.details.error_code` is `ip_not_in_allowed_range`, which concerns the organization's IP allowlist instead of the key's scope.